**Choosing a NuGet package and client for Claude on a cloud platform (C#)**

Cloud platform support in the Anthropic C# SDK ships as separate NuGet packages. Start from the platform that serves Claude for you and pick the row that matches.

| Platform | Package | Client | Beta |
| --- | --- | --- | --- |
| Amazon Bedrock, `bedrock-mantle` endpoint | `Anthropic.Bedrock` | `AnthropicBedrockMantleClient` | |
| Amazon Bedrock, `bedrock-runtime` endpoint | `Anthropic.Bedrock` | `AnthropicBedrockClient` | |
| Claude Platform on AWS | `Anthropic.Aws` | `AnthropicAwsClient` | Yes |
| Microsoft Foundry | `Anthropic.Foundry` | `AnthropicFoundryClient` | |
| Claude Models on Google Cloud (Anthropic managed) | `Anthropic.GoogleCloud` | `AnthropicGoogleCloudClient` | Yes |

Claude Models on Google Cloud (Google managed) has its own package, `Anthropic.Vertex`.

Configuration differs between the clients. On Bedrock, the Mantle client can be given an optional `MantleAwsClientOptions` object. The runtime client, which serves the `InvokeModel` API, takes either `AnthropicBedrockCredentialsHelper.FromEnv()` or credentials you supply explicitly. Foundry offers the same kind of choice: `DefaultAnthropicFoundryCredentials.FromEnv()` or explicit credentials.

The two beta clients both have a workspace ID setting. For Claude Platform on AWS, set `WorkspaceId` on the `AnthropicAwsClient` or define `ANTHROPIC_AWS_WORKSPACE_ID` in the environment. For the Anthropic-managed Google Cloud offering, `WorkspaceId` goes on an optional `GoogleCloudClientOptions` value, and the environment alternative is `ANTHROPIC_GOOGLE_CLOUD_WORKSPACE_ID`.

Note that AWS and Google Cloud each have two packages, so the provider's name alone does not settle which one to install.